**Three mistakes to avoid in Python code around self-hosted Managed Agents sandboxes**

Claude Managed Agents (beta) lets you run every session in a separate self-hosted sandbox, with a poller on the host claiming work and a worker in the sandbox running it. The errors below come up at the host, at startup, and at shutdown.

**Mistake 1: treating the environment key as a shared setting.** The key is for the host poller only. Read `ANTHROPIC_ENVIRONMENT_KEY` and `ANTHROPIC_ENVIRONMENT_ID` there, use the key in two places, and loop with `async for`:

```python
async with AsyncAnthropic(auth_token=environment_key) as client:
    async for work in client.beta.environments.work.poller(
        environment_id=environment_id,
        environment_key=environment_key,
        auto_stop=False,
    ):
        await launch_container(work)
```

Here `launch_container` is your launcher function. It forwards the work item's secret, which Anthropic issues for one session, and never the key.

**Mistake 2: taking the startup error literally.** A worker that exits without running tool calls and names the environment key in its error is missing both a usable secret and the key, or it predates support for running on the secret alone. Supplying the key would put access to every session in the environment inside one sandbox. Verify the worker's version, then verify that the secret arrives.

**Mistake 3: ignoring stop signals.** An `EnvironmentWorker` can upload changed memory files and remove the memory store directories before it exits if its task is canceled when the container stops:

```python
task = asyncio.create_task(worker.handle_item())
loop = asyncio.get_running_loop()
for signum in (signal.SIGINT, signal.SIGTERM):
    loop.add_signal_handler(signum, task.cancel)
with contextlib.suppress(asyncio.CancelledError):
    await task
```

Either signal cancels the task, and `contextlib.suppress` absorbs the resulting `asyncio.CancelledError` at the `await`.